The "Outputs" tab of the eval viewer in Anthropic's skill-creator skill (claude-plugins-official repository) presents one test case at a time. It shows the Prompt that was given and the Output files the skill produced, rendered inline where possible. If grading was run, a collapsed Formal Grades section lists assertion pass/fail. A Feedback textbox auto-saves as the user types. From iteration 2 on, two items are added: Previous Output, collapsed, showing the last iteration's output, and Previous Feedback, displayed below the textbox.